Train, bus, ferry, car and flight options, plus routes that combine them, can be seen together in one place and compared on a map: this is what one Claude marketplace listing promises for any trip a user asks about. The listing says the results appear instantly, whether the journey is local or global. The plugin making this claim is Rome2Rio.